The owner of a small bakery asks Claude for a newsletter paragraph and for a PNG chart of weekly sales. He has heard that AI output is labeled and assumes both items are tagged the same way. They are not, because Claude uses two complementary techniques to mark the content it generates or processes. The paragraph, if written by a supported Claude model, carries an embedded watermark, an imperceptible signal woven into the text itself. The chart gets Content Credentials (C2PA), signed provenance metadata attached to generated files where supported. So the bakery owner's words are marked from within, while his image is marked by metadata that accompanies the file. Some platforms or features may not support certain marking types.